**Tracing what changed the setup during a session**

Mei maintains a large monorepo, and Claude Code sometimes seems to be working from different settings or instructions than she expected. Her workaround is comparing files afterwards and guessing. She wants a targeted log.

Three Claude Code hook events help, each with a `matcher` that filters on a different field:

- `ConfigChange` filters on configuration source: `user_settings`, `project_settings`, `local_settings`, `policy_settings`, `skills`.
- `InstructionsLoaded` filters on load reason: `session_start`, `nested_traversal`, `path_glob_match`, `include`, `compact`.
- `DirectoryAdded` filters on how the directory was added: `slash_command`, `register_repo_root`.

To log only project and local configuration changes, she writes:

```json
{
  "hooks": {
    "ConfigChange": [
      {
        "matcher": "project_settings|local_settings",
        "hooks": [
          { "type": "command", "command": "/path/to/log-change.sh" }
        ]
      }
    ]
  }
}
```

A second entry on `InstructionsLoaded` with `nested_traversal|path_glob_match` records just those two load reasons.